**`mcp__<server-name>__*` in `allowedTools`**

An entry of the form `mcp__<server-name>__*` is a wildcard for the Claude Agent SDK's `allowedTools` option, which Python spells `allowed_tools`. It permits all tools from the Model Context Protocol (MCP) server with that name. For example, `mcp__filesystem__*` covers every tool of a server configured as `filesystem`, and `mcp__claude-code-docs__*` does the same for one configured as `claude-code-docs`.

```typescript
allowedTools: ["mcp__filesystem__*"]
```

```python
allowed_tools=["mcp__filesystem__*"]
```